**`bubblewrap`, `socat` and the sandbox in Code sessions**

`bubblewrap` and `socat` are the system packages that the sandbox in Code sessions uses in Claude Desktop on third-party (3P) on Linux. After installing the offline package, check for their files:

```bash
ls /usr/bin/bwrap /usr/bin/socat
```

If either file is missing, install both packages. Without them, Code sessions run commands outside the sandbox. On Ubuntu 24.04 or later, AppArmor can also block the sandbox, and shell commands in Code sessions then fail or run outside it.